A long-lived connection to a remote MCP server is sometimes impractical, and SEP-3415 (2026-10-05, status Final) provides a delivery mode for that case. The client hands the server a callback URL, and events reach it as POST requests at the moment they occur. This is webhook delivery in the Events extension for Model Context Protocol revision `2026-07-28` onward. The client registers the URL, and later refreshes the subscription before any granted TTL runs out, by calling `events/subscribe`.